**Finding an MCP server's metadata without a pointer**

If a 401 response gives no metadata URL, an MCP client makes two attempts. For an endpoint at `https://your-server.com/mcp`, it requests `/.well-known/oauth-protected-resource/mcp` first and plain `/.well-known/oauth-protected-resource` second. What it is looking for is the Protected Resource Metadata document, which names the trusted authorization servers. The Model Context Protocol (MCP, version 2026-07-28) requires servers using OAuth over HTTP to offer at least one route to it: the well-known URI, the `resource_metadata` value in `WWW-Authenticate`, or both together.